To model a zoo's feeding records, a developer layers schemas the way classes inherit: a reference to a base animal definition, plus a second schema with diet fields, joined by `allOf`. The request to the Claude API returns a 400 error.

Structured outputs (replies constrained by a JSON schema) support `allOf`, but two patterns fail. The first is a list of two or more schemas in which one directly contains `$ref`, `anyOf` or another `allOf`, which is the developer's case. The second is schemas that conflict, such as one declaring a string `type` and another an integer. Writing the fields into a single object avoids both:

```json
{
  "type": "object",
  "properties": {
    "species": { "type": "string" },
    "diet": { "type": "string" }
  },
  "required": ["species", "diet"],
  "additionalProperties": false
}
```

Rules and limits on Claude 5.5 and earlier models differ in some respects.